pqc-scan is a component of the Qrp plugin in the Claude marketplace. According to the plugin's listing, it does two things: it inventories the cryptography in a codebase that a quantum computer would break, and it reports what the scan could not read. The listing says to use it when asked about post-quantum readiness, cryptographic inventory, or a CBOM (cryptographic bill of materials).